A mobile developer is prototyping an app that sends home-measured readings to a test server. She needs to know which fields each reading must have and how to mark it as a vital sign belonging to a particular person.

The record type is the FHIR R4 Observation. The `fhir-developer` skill in Anthropic's Claude for Healthcare plugin, which is experimental and not validated for clinical use, states in its resource examples reference that Observation requires two fields: `status` and `code`. The vital-signs sample adds a `category` with code `vital-signs`, a `subject` reference to the patient, an `effectiveDateTime` and a `valueQuantity`.

```json
{
  "resourceType": "Observation",
  "status": "final",
  "category": [{"coding": [{"system": "http://terminology.hl7.org/CodeSystem/observation-category", "code": "vital-signs"}]}],
  "code": {"coding": [{"system": "http://loinc.org", "code": "8480-6", "display": "Systolic blood pressure"}]},
  "subject": {"reference": "Patient/123"},
  "effectiveDateTime": "2024-01-15T10:30:00Z",
  "valueQuantity": {"value": 120, "unit": "mmHg", "system": "http://unitsofmeasure.org", "code": "mm[Hg]"}
}
```